**Q: A tutorial I followed for Claude Managed Agents memory was written for the Claude API. Can I apply it unchanged on Amazon Bedrock?**

No, three things differ for memory stores (the beta feature that lets an agent keep text documents across sessions).

First, the header. On Amazon Bedrock, memory store requests go out with the `managed-agents-2026-04-01` beta header. Remove `agent-memory-2026-07-22`, which should not be sent there.

Second, the access path. A Claude API tutorial will describe a directory inside the sandbox that the agent works on with file tools. Bedrock has no such mounted directory, and the agent gets to the store through memory tools that the service runs.

Third, the setup steps. Follow AWS's documentation for those.